Programmatic tool calling moves a sequence of tool calls inside Anthropic's code execution sandbox. On Claude Platform, a task that needs five functions would otherwise take five roundtrips, each pairing a `tool_use` block (the call) with a `tool_result` block (the output). With this approach Claude emits a single code block, the sandbox runs it, and the script calls all five functions from within the sandbox. The intermediate results never enter the conversation history.